A property management firm's agent on Claude Fable 5.1 works through maintenance tickets unattended, but the owners want a say before any contractor is booked. The developer's first idea is to soften the start of the system prompt to "the user may check in occasionally."

That edit weakens the recommended autonomy block, the system prompt text that keeps the model from ending its turn early. Its opening, which says the user isn't watching, carries much of the effect and should stay as written. Required confirmations go in a sentence added after it:

```text
You are operating autonomously. The user is not watching in real time and cannot answer questions mid-task, so asking 'Want me to…?' or 'Shall I…?' will block the work. Stop for confirmation before booking a contractor.
```

The last sentence is the firm's own addition, and the remainder of the block follows it. Each confirmation the product needs is listed there specifically.